**Brand-new to Claude Platform on AWS. Every single request fails with a federation error, though Bedrock works fine from the same AWS account. Why?**

The likely cause is that outbound web identity federation hasn't been enabled for that AWS account. Claude Platform on AWS needs it turned on before the first request, and until it is, all requests fail with a federation error. The platform's gateway calls AWS STS to obtain a JWT, which it forwards to Anthropic.

Working Amazon Bedrock calls tell you nothing here, since Bedrock has no such requirement. Enabling federation is a one-time step for each AWS account that hasn't used Claude Platform on AWS before. If you plan to call the platform from several new accounts, do it once in every one of them.